**Q: Syntax for the bar prep skill in the law-student plugin? I want a fixed-length set with my results saved.**

In the law-student plugin of Anthropic's claude-for-legal repository, the skill is invoked as `/law-student:bar-prep-questions`. Its argument is either a subject or one of three options: `--mbe`, `--essay` or `--session <n>`. The last one fits this request, because it runs a focused session of N questions and writes the results to `study-plan.yaml` under `session_history`. A ten-question session looks like this:

```
/law-student:bar-prep-questions --session 10
```

To name a subject instead, put the subject in place of the option.